**Questions and Answers: Setting Up Matter Workspaces in regulatory-legal**

These answers cover the matter-workspace skill in the regulatory-legal plugin of Anthropic's claude-for-legal repository. A matter workspace holds the context for a single client or engagement.

*Are workspaces on after installation?*
No. The default is off, since in-house users work at practice level only. Private-practice users get them turned on at cold-start, the first-run interview, and editing `## Matter workspaces` in the practice-level CLAUDE.md is the other route.

*Where is that file?*
It is at `~/.claude/plugins/config/claude-for-legal/regulatory-legal/CLAUDE.md`. Active matters sit in the same directory under `matters/<slug>/`, and closed ones under `matters/_archived/<slug>/`.

*What happens if the command is run while workspaces are off?*
The skill directs Claude to read CLAUDE.md before anything else. An `Enabled` value of `✗` means the skill does not run. Claude is to explain this without an error, because it is normal for in-house users, and to suggest `/regulatory-legal:cold-start-interview --redo` with a private-practice setting to anyone who really serves multiple clients.

*What should be ready before opening a matter?*
The intake for `new` asks for the client or, in-house, the internal business unit; one or more counterparties; the matter type; a confidentiality level; 2–5 sentences of key facts; any overrides to the practice playbook for this matter; and related matters by slug.

*Which types and levels are offered?*
The types are rulemaking, comment period, gap remediation, agency inquiry, enforcement response, standing topic and other. The levels are standard, heightened and clean-team, and choosing heightened prompts extra care in cross-matter settings.